To print a group's name, description, roles and timestamps in a terminal, set two shell variables first: `GROUP_ID` to the group's tagged ID (for example `rbac_group_abc123`) and `ANTHROPIC_COMPLIANCE_API_KEY` to your compliance API key. Then run:

```bash
curl https://api.anthropic.com/v1/compliance/groups/$GROUP_ID \
    -H 'anthropic-version: 2026-10-21' \
    -H "Authorization: Bearer $ANTHROPIC_COMPLIANCE_API_KEY"
```

That command sends a GET request to `/v1/compliance/groups/{group_id}` on `api.anthropic.com`, which is the Claude API's Get Compliance Group endpoint.